Hannah is porting a helper to the Anthropic TypeScript SDK from a client library in another language. She doesn't know how faithful to be: whether to copy the defaults and option names, and whether to copy the other library's structure too.

CLAUDE.md in the anthropic-sdk-typescript repository splits the question in two. On behavior, a contributor matches the other SDKs. That covers helper and option names, defaults, wire values, retry rules, credential precedence, and environment variables. Structure, naming style, and API shape come from the language at hand, so Hannah's port should read like TypeScript while acting like its counterparts. If she has to diverge from the other SDKs somewhere, the guide says where to record it: in the PR description, not in a code comment.